A URL policy and the code that opens pages should agree on what `iana.org/domains`, written with no scheme, means. In Anthropic's example for Claude's browser toolset (beta, Python and TypeScript SDKs) they do: the policy's check and the backend's `goto` function each put `https://` in front of a schemeless URL. Both need the rule, since the SDK passes an allowed URL to the driver in Claude's original wording and not in the form the policy parsed. That unmodified value is `input.url` in the driver's `navigate` member.